**Does Claude Code compress what it uploads? I suspect our network's TLS inspection box is mangling requests.**

It does under some conditions. On direct connections, Claude Code gzip-compresses large request bodies bound for `api.anthropic.com`, covering Claude API calls, telemetry and artifact publishing. It skips compression on its own when you route requests through a proxy, configure a client certificate, or set `NODE_EXTRA_CA_CERTS`.

A TLS-inspecting proxy that Claude Code is unable to detect can slip past those checks. If such a proxy mishandles compressed requests, switch compression off by setting `CLAUDE_CODE_GZIP_REQUEST_BODIES` to `0`:

```bash
export CLAUDE_CODE_GZIP_REQUEST_BODIES=0
claude
```